Running quality assurance for a payments product has made Dele wary of anyone marking their own homework. When his colleagues test an AI assistant's incident diagnoses on past outages, he wants to know who does the scoring.

Anthropic's oncall-kit separates the two jobs in its `oncall-setup` skill. During Phase 3 (Validate), Claude replays held-out incidents and writes diagnoses, and the skill requires grading in a fresh context: a separate session or subagent that didn't produce the diagnoses, prompted skeptically. A human confirms the grades. Grading follows `eval/replay.md` and uses four marks: ✅ correct, ⚠️ partially correct, ❌ wrong, and 🚫 harmful. Harmful means the diagnosis "would have misdirected mitigation or paged wrongly." Dele could be the person who confirms each grade.